**`ANTHROPIC_DEFAULT_OPUS_MODEL`, `availableModels`, `deniedModels` and flagged requests**

Three Claude Code controls can narrow which Opus models are left for a session:

```
ANTHROPIC_DEFAULT_OPUS_MODEL
availableModels
deniedModels
```

When one of them leaves only an older Opus model, or none, Claude Code 2.1.314 handles a flagged request differently than before. The request is retried on another model rather than ending in a refusal.